Preview before the merge, apply after it: that is the recommended CI pattern for Claude API agents, skills and other resources declared in repository files. Both stages use `ant apply` from the `ant` CLI, each with a different flag. A team that copies the example GitHub Actions workflow `.github/workflows/ant-apply.yml` gets only the second stage, run on pushes to `main`, and no pull request plan.

```bash
# on pull requests: print the plan for reviewers
ant apply --dry-run .

# on the default branch, after merge
ant apply --yes .
```